n8n's AI Workflow Builder is a debugger as well as a workflow creator. When a workflow breaks, the user can describe the problem in the same Claude-powered chat interface used for building and get help fixing it. The Claude customer case study on n8n presents this as an alternative to relying purely on documentation or community forums.